Routines scheduled exactly on the hour can start several minutes late, according to a note added in the Claude Code 2.1.283 release, which also moved the default for new routine schedules to a few minutes past the hour. Read access on GitHub became enough to attach a private repository, for reading, to a session already running, even when the account cannot push to it. Both changes were made to cloud sessions.